A school district's systems analyst is filling in a low-code automation tool that asks for each HTTP header in its own box. The workflow should add teachers to the district's Claude organization. The call to make is the Claude API's Create Invite endpoint, POST `/v1/organizations/invites`, which invites a user by email. Besides the `Authorization` header that carries the API key, a working request sends two more headers:

```
Content-Type: application/json
anthropic-version: 2026-10-21
Authorization: Bearer $ANTHROPIC_API_KEY
```

`Content-Type: application/json` states that the body is JSON, such as `{"email": "user@example.com", "role": "user"}`. The header `anthropic-version`, set here to `2026-10-21`, is an optional string on this endpoint. The analyst puts the real API key in place of `$ANTHROPIC_API_KEY` and points the workflow at `https://api.anthropic.com/v1/organizations/invites`.